# Worked example: uploading a report in a second browser tab

An application uses the Claude API browser use tool (`browser_toolset_20260801`) to attach `summary.pdf` to a web form. It has enabled the optional `file_upload` member in `configs`, and its executor, the code driving the browser, can read the application's files directly. One possible sequence of calls follows.

1. `new_tab` takes no input, opens a tab, and makes it active. The application calls it `tab-2`.
2. `navigate` loads the form, and `find` returns the file input tagged `ref_12`.
3. The upload call arrives:

```json
{
  "type": "tool_use",
  "id": "toolu_01N7gVzFEfZjLjgsYwnrPgrF",
  "name": "file_upload",
  "toolset_name": "browser",
  "input": {
    "target": { "type": "ref", "ref": "ref_12" },
    "paths": ["/home/user/uploads/summary.pdf"],
    "tab_id": "tab-2"
  }
}
```

4. After submission, `list_tabs` reports the inventory without input. Then `switch_tab` activates `tab-1` and `close_tab` closes `tab-2`, each requiring a `tab_id`.

In step 3 the executor places the file straight onto the `<input type="file">` element, which avoids the less reliable native file chooser. A coordinate would not do as `target`, because the call must identify the element itself, so only a reference is accepted.

The call uses `paths` since the file is on the executor's filesystem. Had the executor lacked direct access, the application would stage the file for the browser and the call would carry `document_ids`. The application decides what those identifiers mean and should resolve them only to files staged for this task, just as it scopes `paths`. One call may also carry both fields.

The folder `/home/user/uploads` is separate from the browser's download directory by design. If the two were the same, a page could trigger a download and that file would then be uploadable.